A security-minded lead at a pet-insurance claims app removed a departing intern from two areas on Claude Platform, then tested the credentials that the intern had used. One was dead, while an older one still returned answers from the Claude API.

Both results are expected, because behavior on removal from a workspace depends on the key type. The older credential is a workspace key, a legacy API key without an owner, and workspace keys continue to work when a user is removed. The dead credential came from the Claude Code workspace, which Anthropic creates automatically when a member first signs in to Claude Code with a Claude Console account. Each key there is bound to the member who created it and stops working when that member is removed. Removing someone's membership does not cut off a workspace key that they still have.